Prompt evaluation workflows improve prompts for Claude systematically, by measuring their performance objectively. No single assembly is required: these workflows can be built in many different ways, and various open source and paid tools exist to support them. What carries over between them is the core process of drafting a prompt, testing it on a dataset, grading the results and revising. A developer working with the Claude API who understands that process can begin with a small setup and scale it up as needed.